Six custom skills divide up the work that Claude does on Miro boards from Claude Code. Browsing belongs to `/miro-browse`, diagrams to `/miro-diagram`, documents to `/miro-doc` and tables to `/miro-table`. Spec extraction is handled by `/miro-code-spec`, and visual review of pull requests by `/miro-code-review`. All six come with the Miro plugin, which is listed in the Claude plugin marketplace.